**Total beginner here. The Claude hello-world for Rust uses `?` inside `main`. What makes that legal?**

The return type does. In the basic example for the Anthropic Rust SDK (beta), `main` returns `anthropic::Result<()>`, so `?` can pass an error up and out. The `#[tokio::main]` attribute lets `main` be async. Two calls use `?`: creating the client and sending the request.

```rust
use anthropic::{
    Client,
    types::messages::{MessageCreateParams, MessageParam, Model},
};

#[tokio::main]
async fn main() -> anthropic::Result<()> {
    let client = Client::from_env()?;

    let params = MessageCreateParams::builder()
        .model(Model::ClaudeOpus5_6)
        .max_tokens(1024)
        .messages([MessageParam::user("Hello, Claude")])
        .build();
    let message = client.messages().create(params).await?;
    println!("{}", message.text());
    Ok(())
}
```

Once both succeed, `message.text()` supplies Claude's reply for `println!`, and `Ok(())` ends the function.